**A test token got pasted into a note weeks ago, and the note has been edited since. What cleans up one old snapshot?**

Redaction does that. In Claude Managed Agents memory stores (public beta), each change to a memory leaves a historical memory version, and `redact` scrubs the content out of one of them. The call takes the version's `memver_...` ID. In Python:

```python
client.beta.memory_stores.memory_versions.redact(version_id, memory_store_id=store.id)
```

Its intended uses are leaked secrets, PII and user-deletion requests. For a secret that has already been written, delete the memory and redact the affected versions. Credentials should never go into a memory store, because memories are returned verbatim into later sessions. Use vault `environment_variable` credentials for them.